**Daily check of stored Security posture events (Compliance API)**

The daily check compares two sources once a day: the attestation activities that your security information and event management (SIEM) system has stored from the Compliance API's Activity Feed, and the current results from the Security posture endpoint. Its job is to find what the SIEM store lacks. Neither source is complete alone, since the feed can deliver an activity late and the endpoint keeps no history. A team that only reports current results can skip the check.